**Q: Transcripts that we record from Claude Managed Agents sessions occasionally begin partway through the agent's first reply. No errors, no disconnects. What eats the beginning?**

Check the order of your first two calls. If the kickoff event (the `user.message` that starts the work) goes out before the session's event stream is open, you have a race. The agent may pick up the message and emit its first events while no consumer is attached, and your client misses them.

Always open the stream first and send second. In the TypeScript SDK, that means awaiting `client.beta.sessions.events.stream(session.id)` before you call `client.beta.sessions.events.send(...)`. With the stream already open, your consumer is attached by the time the agent can react to the message.